**So if I just have a loose pile of documents and no matter slug, the conflicts check doesn't block /chronology, right?**

Correct, with a caveat about what you do with the result. The claude-for-legal `/chronology` skill applies its conflicts gate in `--matter` mode, where Claude must find the matter's slug in `_log.yaml` before proceeding. Running `--documents` mode against an ad-hoc document set that has no matter slug is exempt from that gate. The skill says, however, that output produced this way should be treated as pre-matter research and should not be filed as if it were matter work product.